**Q: Why might Claude get something wrong when I ask about news from the past few weeks?**

The likely reason is the model's knowledge cutoff, the date up to which its training data runs. Claude models may not be aware of events or information from after their respective cutoff dates, so a model asked about more recent events may not have accurate information. Compare the date of the event with the cutoff of the model that you asked. Claude Sonnet 4.6 was trained on data up until August 2025, so it may be unaware of something that happened in December 2025. The same limit applies to models with later cutoffs: Claude Opus 5.6, trained on data up until October 2026, may not know about events after that month.